The `command` value that the Claude API's bash tool (`bash_20250124`) sends to an application is untrusted model output. Since the application's own code executes it, the application has to contain it. Commands should run in an isolated environment, which can be a container, a virtual machine or a restricted user account. The application should also set timeouts and resource limits on execution and write every command to a log.